**The `bash` tool versions in the beta Claude Messages API**

`bash_20241022` and `bash_20250124` are the two versioned definitions of the bash tool in the beta Claude Messages API (`POST /v1/messages`). The version goes in the definition's `type` field. The `name` field does not vary: both versions require the literal `"bash"`. That name is how the model calls the tool, and it is the name that appears in `tool_use` blocks.

```json
{"type": "bash_20250124", "name": "bash"}
```

The other version is declared the same way, with only `type` changed:

```json
{"type": "bash_20241022", "name": "bash"}
```